**Worked example: one mortgage customer, three service patterns**

Anthropic's financial services guide to building autonomous AI agents describes three patterns for customer service automation. This example follows a mortgage applicant through them, building on the guide's own illustration of an application that begins on mobile and continues in a branch.

*Starting on mobile.* The customer opens a mortgage application on a phone. Under the guide's omnichannel support pattern, Bedrock's unified API deploys a single Claude agent that preserves context across channels. Amazon Pinpoint serves mobile, Amazon Lex serves voice, and AWS AppSync handles real-time synchronization.

*Continuing in the branch.* A branch representative picks up the application later. In the guide's account, Claude maintains the full context and prepares documentation via Textract.

*Asking a question.* Suppose the customer contacts support about the loan. The guide's intelligent routing and resolution pattern uses specialized Claude agents for different service areas, including account inquiries, disputes and loan applications. Amazon Connect routes the customer to the right agent immediately. Before the conversation begins, the system analyzes previous interactions, account status and real-time sentiment to supply context.

*Handing off to a person.* Suppose the question proves complex. The guide's escalation and human-in-the-loop design, meaning a design that brings human experts into the process, has Amazon Connect monitor sentiment and complexity scores and trigger an escalation workflow when needed. Claude prepares a detailed summary covering history, attempted resolutions and recommendations. Lambda functions enable real-time expert guidance without interrupting the customer's experience.